An engineering director launched Claude in his company's Slack an hour ago. A developer asks it to look at an issue and a repository, and it can reach neither. The director assumes the setup failed and considers starting over.

Nothing is broken. Claude Tag, the Slack product on Team and Enterprise plans, starts with no access of its own to an organization's external systems, and connecting them comes after launch. Two jobs remain. The first is to connect the services Claude will work in, such as the issue tracker or the data warehouse; an Owner or a Claude Tag admin can configure these for all of Slack, one workspace, or one channel. The second is to grant repositories to the Claude GitHub App.

Separately, members can let Claude use the personal connectors on their own claude.ai accounts for their own requests.